**Q: Empty `allowWrite` in srt = nothing writable, correct?**

Correct. Writes in Anthropic Sandbox Runtime (srt) are allow-only. They are denied everywhere by default, so `allowWrite: []` leaves the sandboxed process with no write access at all. Every writable location has to be listed explicitly; `allowWrite: [".", "/tmp"]`, for instance, permits writes to the current directory and to /tmp. To protect something inside a writable area, add it to `denyWrite`, which creates exceptions within the allowed paths, and the deny takes precedence. In `~/.srt-settings.json`, a configuration that allows the current directory but protects one folder looks like this:

```json
{
  "filesystem": {
    "denyRead": [],
    "allowWrite": ["."],
    "denyWrite": ["~/sensitive-folder"]
  },
  "network": {
    "allowedDomains": [],
    "deniedDomains": []
  }
}
```